**From a goal to built code: the method of Claude Code, Level 2**

Anthropic's Claude Code workshops differ in how much work is delegated. At Level 1, the participant carries one ticket through to a reviewed pull request. At Level 2, the participant gives Claude Code a whole project of their own, and Claude Code experts join the call to take questions and unblock anyone who stalls. Three of the Level 2 activities concern how such a project gets built.

The first is specification. Claude Code interviews the participant about their goal and turns it into a spec, meaning a written description of what is to be built. The spec is split into pieces, and every piece carries acceptance criteria, the conditions that it has to meet to count as done.

Next comes a tests-first handoff. Working from the spec, Claude Code writes tests that fail at the outset. The participant then has Claude Code build until those tests pass, with fewer stops for approval along the way.

The third activity divides the labor. The pieces of the project are run in parallel with subagents, a Claude Code feature that Level 1 covers, and the participant then brings the pieces back together.

The spec feeds both of the later activities: it is the document from which the failing tests are written, and it is where the project is first divided into pieces.